**Q: How do I fetch a single network rule from a Claude Tag Bundle through the API?**

Use Get Bundle Domain, one of the Claude API's beta organization endpoints for Claude Tag. A Bundle's network rule is called a Bundle Domain, and you retrieve one with a GET request that names both the Bundle and the rule:

```
GET /v1/organizations/claude_tag/bundles/{bundle_id}/domains/{domain_id}
```

Put the Bundle's identifier in place of `{bundle_id}` and the Bundle Domain's identifier in place of `{domain_id}`. The call returns that one Bundle Domain as a `BetaClaudeTagBundleDomain` object. The full URL begins with `https://api.anthropic.com`.